**`anthropic.session.id` span attribute**

`anthropic.session.id` is the OpenTelemetry attribute to group by when you want an entire Claude Managed Agents session, including all of its threads. Apply the grouping across traces, because one session's spans can land in several of them. That happens, for example, when you send a later request from a new root trace. A session can also have several threads when multiagent orchestration is on, and grouping by this ID brings those threads together as well.